**No fresh policy, no session**

Ingrid updates her organization's Claude Code rules from the claude.ai console. She wants a session to begin only after it has pulled the current rules, and she accepts that a developer whose fetch fails can't start.

The key for this is `forceRemoteSettingsRefresh`:

```json
{
  "forceRemoteSettingsRefresh": true
}
```

Server-managed settings are policy delivered from the claude.ai console or a gateway. With this key set to `true`, a Claude Code session that fetches server-managed settings waits for a fresh fetch at startup and exits if that fetch fails. This behavior is called fail-closed enforcement.

The condition matters: the key describes sessions that fetch server-managed settings. Ingrid should tell developers that an exit at startup may mean the fetch failed. The key is managed-only, so Claude Code reads it only from a managed source, and it has no effect in user or project settings files.